**Recipe: product taglines through Message Batches in Python**

You need the `anthropic` package, an API key in `ANTHROPIC_API_KEY`, and a few prompts. A Message Batch is an array of Messages API requests submitted together, and the Anthropic Python SDK supports it under `client.messages.batches`.

**Step 1: weigh a prompt.** Token counting works before any request is made. Hand `model` and `messages` to `client.messages.count_tokens()` and read `input_tokens` from the result. As a reference point, the lone user message "Hello, world" counts as `10` with `claude-opus-5-6`.

```python
import anthropic

client = anthropic.Anthropic()
prompts = {
    "kettle": "Write a tagline for a steel kettle.",
    "lamp": "Write a tagline for a desk lamp.",
}

count = client.messages.count_tokens(
    model="claude-opus-5-6",
    messages=[{"role": "user", "content": prompts["kettle"]}],
)
print(count.input_tokens)
```

**Step 2: wrap and submit.** Every item in `requests` has two keys. `custom_id` is the item's identifier, and `params` contains the parameters of an ordinary Messages API request.

```python
client.messages.batches.create(
    requests=[
        {
            "custom_id": name,
            "params": {
                "model": "claude-opus-5-6",
                "max_tokens": 1024,
                "messages": [{"role": "user", "content": text}],
            },
        }
        for name, text in prompts.items()
    ]
)
```

**Step 3: wait.** The batch has been processed when its `.processing_status` equals `'ended'`, and the results can be accessed from that point.

**Step 4: collect.** Pass the batch ID to `results()` and iterate. The ID below is a placeholder for your own. Test each entry's result type first, and read the message content only from entries marked `"succeeded"`.

```python
batch_id = "batch_abc123"
for entry in client.messages.batches.results(batch_id):
    if entry.result.type == "succeeded":
        print(entry.result.message.content)
```